Overwritten edits are what results when two parallel Claude Code instances change one file. Prevention lies in how the job is divided: every instance gets its own set of files, different from the sets the others own. This ownership rule is the best practice for avoiding file conflicts in agent teams, the experimental Claude Code feature where a lead session coordinates teammates once `CLAUDE_CODE_EXPERIMENTAL_AGENT_TEAMS=1` is set.